While Claude works through long tasks, Fatima watches the Claude Code spinner and wishes it showed a running number. She likes the spinner as it is and only wants a few words added after it.

A Claude Code mod, which is a plugin with event handlers called hooks (v2.1.287 or later), can rewrite the spinner's `suffix` prop. A `ui.render` hook filtered with `{ component: 'Spinner' }` runs each time Claude Code draws the spinner. It calls `next`, the function that passes the event on, with a copy of the event `e` whose `suffix` holds the new text:

```javascript
on('ui.render', { component: 'Spinner' }, async ($, e, next) => {
  return next({ ...e, props: { ...e.props, suffix: ' · tool calls: ' + calls + '…' } })
})
```

Here `calls` is a counter that the mod's `tool.call` hook increments. Claude Code draws its usual spinner with the text after the word, as in `Thinking · tool calls: 2…`.